`banner` ("Organization banner") is an object-type managed-configuration key in Claude Desktop on 3P, supported since version 1.7196.0. It displays a persistent banner across the top of the app window after sign-in. The boolean attribute `enabled` turns the banner on. When `enabled` is false or unset, the other banner fields are ignored.

```json
{
  "banner": {
    "enabled": true,
    "text": "Pilot deployment"
  }
}
```